**Where's the setting to raise the tool call limit?**

*My agent on self-hosted Claude Managed Agents uses only MCP tools and eventually stops with `tool_use_limit_reached_error`. It's my server, so there must be a config value.*

That limit isn't adjustable, even on your own server. One cause of this error is the session's primary thread reaching 500 consecutive replies that called tools, with no answer in between from a client or from a worker (the process that runs tools such as `bash`). An agent that calls nothing but MCP tools fits that pattern.

To carry on, send a `user.message`. If your client sends it automatically, give the session a budget, since its spending is otherwise unlimited. An error message beginning with `This turn stopped because 5 model responses` points to a different cause: replies ran out of room during a tool call.